**Where do the inputs for a latency test's price tag come from?**

*We have no usage logs yet, only the repository. Am I stuck?*

You can still produce a figure. The expected spend of a Claude API latency test has two inputs: token counts and prices. Token counts come from the application's logs when it has them, and they can also be read from its code, which is your situation. Prices come from the currently published Claude API pricing, fetched before any dollar amount is stated.

Apply those prices to the token counts and you have the number to put forward for approval before the first billed run. It doesn't have to be exact: a first answer marked "estimated" is acceptable.